Workspace search lets Claude Tag, which is Claude inside Slack, find messages by keyword in public channels, including ones Claude is not a member of. It is the same search any Slack user has. Two limits apply: the search is unavailable in channels that include guests, and an admin can restrict it to channels Claude is in. Finding a message is broader than acting somewhere, because Claude works only in channels it has been added to. To have it participate in a channel directly, invite it:

```
/invite @Claude
```